**Support ticket: "My thread works, but nothing is cached"**

*Customer.* I'm using the Python SDK thread helper with message threads (beta, Claude Messages API). Turn two sends just my new message, so I assumed that the earlier turns come from the prompt cache. They don't seem to. Is claude-opus-5-6 even seeing them?

```python
thread = client.beta.messages.thread(
    model="claude-opus-5-6",
    max_tokens=1024,
    system="You review chess games.",
)
thread.send({"role": "user", "content": "I opened with the Sicilian."})
second = thread.send({"role": "user", "content": "What plans suit Black?"})
```

*Reply.* The model does see them. A message thread stores the conversation on the server for a short time, and the API rebuilds all of it before calling the model. Your usage is right as well: `client.beta.messages.thread(...)` only prepares the helper, the first `send` creates the thread, and the second continues it. `second` is a normal message, so read the blocks in `second.content` whose `type` is `text`.

Caching is a separate matter. A thread cuts what you upload, and it does so whether or not caching is on. Your setup never asks for caching, so none happens. Add the optional top-level field, which requests prompt caching on each turn:

```python
thread = client.beta.messages.thread(
    model="claude-opus-5-6",
    max_tokens=1024,
    cache_control={"type": "ephemeral"},
    system="You review chess games.",
)
```

Placing cache breakpoints yourself is the alternative. A conversation as short as your sample may still go uncached, because caching starts only when the full conversation, together with `system` and `tools`, reaches the minimum cacheable length.